**Q: We moved our AI security server to a new hostname and updated the URL in the Inference hooks settings on claude.ai. I figured the custom headers would carry over, but our server isn't getting the credentials anymore. Bug?**

That is intended behavior. In Inference hooks for Claude Enterprise, changing the **Endpoint URL** clears all stored custom request header values, which are the static values sent with each verdict request so your server can authenticate the caller. They are cleared so that your credentials are never sent to a new destination. Open the endpoint dialog box, re-enter the header values, and click **Save**. Expect to repeat this after any URL change.